A theater company's developer maps Claude Enterprise work for a touring production, expecting one row per thread. The export shows more rows than threads, all under the project owner's name.

In the Compliance API, a project in the new projects experience runs its conversation and each thread as one or more remote sessions. On `GET /v1/compliance/apps/sessions/remote`, each has `product_surface` `claude_projects`, the project's ID in `claude_project_id`, the project's owner in `user`, and `agent_id` `null`. Several rows per thread and a single name are therefore normal.

A thread that runs on a user's machine can also be returned by the local session endpoints (`/v1/compliance/apps/sessions/local`), and no field links the two records. Apart from those on-machine threads, sessions that one of the project's sessions starts for a user are not returned by the `project_ids[]` filter, and the project's `chats_count` doesn't count them.